**Does an engineering leader really need to use AI tools personally, or is backing the team enough?**

DoorDash co-founder and CTO Andy Fang advised leaders to use AI themselves. In his Office Hours interview with Boris Cherny, he gave two reasons: it lets leaders encourage their teams to adopt AI, and it builds empathy for the anxiety or stress engineers may feel as they change how they work. Fang called the shift "kind of an identity crisis" for engineers tied to the craft of the code they write. Playing with the tools, he said, is the best way to understand how powerful they are and how drastically a workflow needs to change.